**A redirect chain needs every origin allowed**

Suppose a site framed by an MCP App view in Claude redirects from `https://editor.example.com` through `https://login.example.com` to `https://app.example.com`. Allowing only the final address is not enough, since the intermediate origin has to be allowed by Claude as well. This is the redirect rule for embedded sites, the websites an MCP App loads in an `<iframe>`. A related navigation rule lets such a site change pages within its own frame and post forms to its own origin, while the surrounding Claude page stays out of its reach.